Connect GitHub is Step 2 of setup for Claude Tag, the Team and Enterprise product that has Claude work in Slack channels. The step appears if your GitHub organization doesn't yet have the Claude GitHub App. An owner of the GitHub organization installs the app at this point. Completing it during setup is optional: you can skip Connect GitHub, then install the Claude GitHub App and grant repositories later.